After a Word document is copied, renamed, or moved to another folder, its earlier conversation with Claude is offered rather than reopened automatically, and the user brings it back by selecting "Continue". Under the original name and location, the latest conversation returns on its own along with a notice, and "New chat" is the control for beginning again. Both controls belong to the Claude pane of the Claude for Word add-in.